# Four wrong assumptions about Compliance API access

**"Organization data includes the list of users."** On a Compliance Access Key, the scoped key that Claude Enterprise owners create for the Compliance API, `read:compliance_org_data` covers names, types, roles, and groups, along with the effective settings of organizations under the parent. It also reads an organization's Security posture, meaning the current results of most of its security controls, with the attestations that the response shows. Listing users or group membership takes `read:compliance_user_data`. Seeing who made an attestation takes the two scopes together, and yields a user ID where the endpoint returns one.

**"The key sees only what its creator can see."** With `read:compliance_user_data`, a key can read all chats, files, projects, and session transcripts across the organizations it covers, whether or not the primary owner has viewed them. The scope extends to messages, session metadata, organization users, user preferences, and group members.

**"A key made in claude.ai spans the whole tenant."** The claude.ai API settings page issues keys for a single organization, and such a key cannot access any other. Access to every organization under the parent requires a parent-organization key, which is created at admin.claude.com under Centralized Management. The choice is made when the key is created.

**"An admin key can call everything."** A Console Admin API key (`sk-ant-admin01-...`), created by an organization admin in the Claude Console, can reach the Activity Feed, Safety Cases, and Safety Notices at most. Any Compliance API endpoint that demands some other scope answers it with 403 Forbidden. A call for chats, which need `read:compliance_user_data`, is one example.